While writing typed models for session data, Ingrid notices that the field holding the IAM role is allowed to be null. She wonders whether that means she can start agent jobs that have no role at all, and how much handling the empty case deserves.

In Managed Agents on Amazon Bedrock (beta), `execution_identity` is the IAM role a session runs as, shaped `{"type": "aws_role", "role_arn": "<role ARN>"}`. The field is null only for a session that was stored with no role, and no request can create such a session. A null value is therefore not a mode that Ingrid can choose through Create Session (`POST /anthropic/v1/sessions`).

Her parser should still accept the case, because the response type declares the field as optional and nullable. For the sessions her own requests create, she will not see null there. The role is fixed at creation and does not change.